An in-house developer at a fitness studio wants her Windows app to hear about everything that happens to a Zoom class recording, and she wonders what to write first. Step 1 of the Windows local recording guide in the partner-built Zoom plugin (anthropics/knowledge-work-plugins) is a recording event listener: a class that inherits from `ZOOMSDK::IMeetingRecordingCtrlEvent` in the Zoom Meeting SDK and overrides its virtual callbacks. The example calls it `MeetingRecordingCtrlEventListener`. An abridged declaration follows:

```cpp
class MeetingRecordingCtrlEventListener
    : public ZOOMSDK::IMeetingRecordingCtrlEvent {
public:
    virtual void onRecordingStatus(ZOOMSDK::RecordingStatus status) override;
    virtual void onCloudRecordingStatus(ZOOMSDK::RecordingStatus status) override;
    // remaining callbacks omitted here
};
```

Although the goal is local recording, the full example also overrides the cloud recording and smart recording callbacks. Some bodies, such as the two smart recording ones, hold only a comment.